A developer testing end-customer attribution on Vertex AI or Amazon Bedrock might send a Claude request with a customer's ID, see it succeed, and conclude that attribution works. That conclusion isn't safe. On these two platforms, success leaves open whether the ID corresponds to any registered customer record. The record in question is a user profile, and the unconfirmed value is its user profile ID, which begins with `uprof_`.